Delete code artifact and a manual step in claude.ai finish two cleanups that other Compliance API deletes (Claude Enterprise only) leave open. The endpoint removes code artifacts, which stay after a chat is deleted, whether Claude created them in the chat or a user created them by sharing content from it. The manual step concerns Cowork scheduled tasks in a classic project, the kind that bundles chats. Delete project leaves those tasks, no Compliance API endpoint deletes them, and the user who owns a task can delete it in claude.ai.